In a warehouse, handheld scanners send questions about packing rules to a small gateway service that builds and signs raw HTTP calls without an SDK. The engineer wiring it to Claude Platform on AWS, where Anthropic runs inference and AWS handles authentication, needs to know where to send the calls, what name to sign with, and whether anything extra must be attached.

Three values define the request:

```text
Base URL:            aws-external-anthropic.{region}.api.aws
Paths:               /v1/{endpoint}
SigV4 service name:  aws-external-anthropic
```

The paths are those of the Claude API. SigV4 is the AWS request-signing method, and the signature uses `aws-external-anthropic` as its service name.

Every inference request and resource request must also include the `anthropic-workspace-id` header. An engineer who copies gateway code from an Amazon Bedrock project will not find that header there, because neither `bedrock-mantle` nor `bedrock-runtime` has an equivalent.